**Coming back to finished agents after a long meeting**

Jonas starts several agents in Claude Code before an afternoon of meetings. He used to slip out within the hour to send follow-ups while the finished agents were still ready.

Claude Code 2.1.341 (December 9, 2026) improved the agents view on this point. While the view is open, agents that have finished usually stay ready for up to 4 hours instead of one.

Two limits apply. The longer period holds while the agents view is open, so Jonas leaves it open before he walks away. And it is "usually" and "up to" 4 hours rather than a guarantee, so a finished agent may not stay ready for the whole period.